A support triage agent serves as the worked example for risk detection in Claude Managed Agents. It followed instructions hidden in a ticket, and as a result it has a high-risk session. The administrator's fix is to turn off the tools that the agent doesn't need. Its existing sessions are then updated, since they still have the tools they started with.